An incoming demand letter may relate to something the company has already handled. It could come from a counterparty who has a matter on file (a direct match), resemble a type of matter seen with that counterparty before (a type match, where closed matters still count because they inform pattern), or touch the same contract, product, or project and so possibly be the same dispute (subject overlap). Anthropic's claude-for-legal litigation-legal plugin has Claude search `_log.yaml` for all three during the portfolio cross-check of `/demand-received`.